**Why can't Claude read the console or upload files in my browser agent?**

*I added `browser_toolset_20260801` and figured everything in it would be active.*

Four member tools of the Claude API's browser toolset are off by default: `javascript_exec`, `file_upload`, `read_console` and `read_network`. You switch one on through the `configs` map in the tool entry:

```json
{"type": "browser_toolset_20260801", "configs": {"javascript_exec": {"enabled": true}}}
```

Use the member's own name as the key, for example `read_console`. Two conditions should hold before you enable one. Your executor, the code that performs Claude's calls in the browser, must implement that member, and the task must need it. Take extra care with `javascript_exec`, which has the page's full privileges and belongs only in sessions holding no credentials.